**Q: I figured plugin skills were fixed. /design-handoff from Claude's Design plugin doesn't follow our team's conventions, so am I stuck with its output?**

No. A plugin skill such as `/design-handoff`, which generates developer handoff specs from a design, is a starting point. You can customize it with your own practices and expertise by talking with Claude, or save what you've done in a task as a skill of your own. One prompt offers both routes:

```
Make what we've done in this task so far into a skill, or edit the /design-handoff skill with my feedback.
```

After a few minutes of conversation, the skill runs with your standards from then on.